**How to inspect a CA certificate before uploading it to a Claude Enterprise MCP tunnel**

These steps apply when you use your own certificate authority (CA) with an MCP tunnel in Claude Enterprise. Two certificate options have rules of their own, "Your own CA" and "Your own server certificate", so know which one you use before you start.

1. **Open the file.** It must hold exactly one certificate in PEM encoding, and its size can be at most 8 kB. A file that bundles several certificates does not fit the rule.

2. **Read the dates.** The certificate must be inside its validity period under either option. If your option is "Your own CA", count the days left as well: more than 90 must remain.

3. **Look at the signature.** SHA-256 is the minimum, and anything stronger is fine. The same minimum applies to a server certificate that you issue yourself.

4. **Confirm three extensions.**
   - `BasicConstraints` says `CA:TRUE` and is marked critical.
   - `KeyUsage` lists `keyCertSign` among its values.
   - `SubjectKeyIdentifier` exists.

5. **Identify the key.** With "Your own CA", the key must be ECDSA and must carry no passphrase, so an RSA key is ruled out at any size. With "Your own server certificate", the CA key can be ECDSA or RSA of 2,048 bits or larger.

As an example, a single 2 kB PEM certificate with an ECDSA key, a SHA-384 signature, all three extensions and 60 days left passes steps 1, 3 and 4. It fails step 2 under "Your own CA", because 60 days is short of the threshold.